By its fortieth step, a genealogy agent built on the Claude API is dragging along every census page and ship manifest it has fetched. Those old tool results pile up in the conversation and make the long loop expensive.

Two server-side features fit: context editing, which clears old content, and compaction, which condenses the history. A third option is a client-side prune at natural boundaries, such as finishing one family branch. That option has to be gated by model, because a client-side edit of earlier turns invalidates later thinking on models that run the preserved-thinking check.

Every edit breaks the prompt cache from that point onward, so each one has a price. These levers are skipped when loops are short or when the cleared content is still needed, for example when a later record must be compared against an early manifest.